**Checking `emails[type eq "work"].value` against the SSO claim**

`emails[type eq "work"].value` is the SCIM attribute whose mapped value is the email that Microsoft Entra ID sent to Claude. To see it, open Enterprise applications → [Claude SCIM app] → Provisioning → Provisioning logs, pick a recently provisioned person, and inspect Modified attributes. Compare it with the email claim under Enterprise applications → [Claude app] → Single sign-on → Attributes & Claims, or for OIDC apps under App registrations → [Claude app] → Token configuration. Source attributes that point to different fields confirm the mismatch. This check serves Enterprise plans and Console organizations using SCIM.